**Which project costs can shift after the fact, and which are locked? I reconcile these numbers every month.**

It depends on whether the usage had a project when it occurred. In reports by project from Claude Platform's usage and cost analytics API (beta, header `analytics-usage-cost-2026-08-24`), usage that was assigned to a project at that moment stays in that project.

The part that can shift is unassigned usage from before December 15, 2026 (UTC). A past month's split by project can be calculated again, and that usage can then move into a project for the first time, into a different project, or into the rows with no project. Unassigned usage from that date onward stays in the rows with no project.